**Q: Can you show me a concrete mapping from API endpoints to MCP tools? Does every endpoint need to end up in some tool?**

No, an endpoint that no task needs can stay out of the MCP server. Claude Academy uses a fictional room booking API with four endpoints. Staff ask Claude for two tasks, finding an available room and booking it, so the server has only two tools:

| Endpoint | What it does | Tool |
|---|---|---|
| `GET /rooms` | Lists rooms | `find_available_rooms` |
| `GET /bookings?day=` | Lists a day's bookings | `find_available_rooms` |
| `POST /bookings` | Adds a booking | `book_room` |
| `DELETE /bookings/{id}` | Cancels a booking | None |

`find_available_rooms` combines two endpoints, and `book_room` uses one. The cancel endpoint gets no tool because neither finding nor booking a room uses it.